**`item_id`: the key to a flagged message**

`item_id` identifies one flagged message in a Safety Case's `transcripts` list. Pass it to the retrieve method of the Safety Cases API (beta) in the Anthropic Python SDK:

```python
import anthropic

client = anthropic.Anthropic()

item = client.beta.compliance.review.items.retrieve("msg_01XFDUDYJgAACzvnptvVoYEL")

print(item.to_json())
```

The result is a `compliance_review_item` with the message and the sender Anthropic recorded. On Claude Platform, this client takes an access token with the `flagged_messages:read` scope from your CLI sign-in or federation settings.